Batch processing is the recommended route on Claude Platform for extended thinking requests with very large budgets. Extended thinking is the deprecated mode in which `budget_tokens` sets how much an earlier model, such as Claude Opus 4.5, aims to think before answering. Once that budget exceeds 32,000 tokens, the request should be sent through batch processing so that it avoids timeouts.